**Lost edits and a manual cleanup after a hard kill**

Unsynced memory edits don't survive when a self-hosted Claude Managed Agents worker is killed before it can clean up. The host also needs attention afterward. If the session used a store named "User Preferences", the operator deletes `/mnt/memory/user-preferences/` before another session attaches that store. Stopping with SIGTERM wired to cancellation, plus at least 30 s of grace, avoids both problems, because that path still uploads changed files and removes the directory as part of `EnvironmentWorker` teardown.